Members of Team and Enterprise plans may need an organization owner or admin to turn on access for the organization before they can bring Claude Academy content into their chats. After that, setup in Claude on the web or desktop is the usual one: go to Customize → Connectors, pick Discover, locate Claude Academy, and click Connect. A final check in the chat's tools menu confirms that the Claude Academy connector is enabled for the conversation.